**Q: I'm evaluating the Docker Compose install for MCP tunnels on Claude Platform. Is it limited to one VM, and can I treat it as security-approved out of the box?**

The Compose deployment for MCP tunnels (research preview, access by request) brings up the tunnel stack as hardened containers on one host. You are not stuck with a single machine, though: for availability, replicate the same configuration across several hosts.

Don't read "hardened" as a finished security review. The Compose setup is one reference approach, and adapting it to meet your organization's security requirements is your responsibility as the operator. Use it as the starting point and change what your requirements call for.